Kofi is building the container image that will pick up Claude Code jobs for his game studio. Before he finishes it, he wants to know what the container is responsible for and which credential it will have when it boots.

In a self-hosted Agent Proxy setup, that container is a runner. A runner can be a pod, a VM, or a container. It registers with Anthropic, takes a session (the Claude Code process that does the work), and checks out the session's repository.

The runner holds the secret it starts with, and there are two possibilities. One is the environment secret, the credential that registers runners. The other applies to an on-demand runner, which has the single-use secret that its `spawn-runner` hook receives. Kofi's containers will be on-demand runners, so he expects the single-use secret.